**A `project_file` entry, field by field**

`project_file` is the attachment type for uploaded files in the Claude Enterprise Compliance API. In the sample List project attachments response, this entry describes a PDF:

```json
{
  "id": "claude_file_01UaT9wBcDfGhJkLmNpQrSv7",
  "created_at": "2026-04-10T08:09:10Z",
  "filename": "dashboard_mockup_v1.pdf",
  "mime_type": "application/pdf",
  "size_bytes": 482133,
  "md5": "56367e4d2705cc9c025ad07424e944f0",
  "type": "project_file"
}
```

It includes `size_bytes` and `md5`. The plain-text `project_doc` entry in the same sample, `requirements.md`, has neither and carries just `id`, `created_at`, `filename`, `mime_type` (`text/plain`), and `type`.